Esc, Esc (the Esc key pressed twice) opens the rewind/checkpoint menu in Claude Code. From that menu you can roll back to an earlier point in the session, meaning the current run of `claude` from launch to exit. One press of Esc does something else: it interrupts Claude mid-response. The related command `/rewind` rolls the conversation, your code, or both back to an earlier checkpoint. Bindings differ slightly by terminal and IDE; `?` displays the exact set.